**Split IDs in `_state.json`**

`_state.json` records the data split for an eval hill-climb, the loop that improves a Claude-powered app round by round. The IDs of the cases in each slice are written exactly as they appear in the `prompt_id` field of `baseline/results.jsonl`, which holds the baseline run's rows. Exact copying matters because a runner that sanitizes ids for file paths keys its rows on the sanitized form. The split is fixed once and is not changed during the loop.